**My enum parser throws on any unknown `reason` in `input_transformations`. Strict is safer, right?**

Not for this field. Code that reads the Claude API's `input_transformations` array (returned with the `thinking-binding-controls-2026-08-01` beta header) should ignore any entry whose `type` or `reason` it doesn't recognize.

Among the documented reasons, just one calls for a change on your side. `prefix_binding_mismatch` means the content before a thinking block differs from what the block recorded, and that is yours to fix. `model_binding_mismatch` (this model can't read another model's blocks) and `organization_binding_mismatch` (another account produced the block) are not yours to fix. In Python, given a `response` from the beta Messages method:

```python
for entry in response.input_transformations or []:
    if entry.type in ("thinking_dropped", "thinking_mismatch_allowed"):
        if entry.reason == "prefix_binding_mismatch":
            print("fix needed:", entry.path)
```